Dictation, the Claude feature that turns speech into text in the message box, works slightly differently by device. On a computer, you press the mic, speak, and send the message when you are ready. On a phone, you tap the mic, speak, and then tap the arrow to send. Where the app offers hold to talk, there is a further option: keep the mic held down while you talk, and letting go sends the message.